# Decision guide: let a task expire or delete it (MCP SEP-1686)

Under the Model Context Protocol proposal SEP-1686 (Tasks, created 2025-10-20), a requestor, meaning the party that sends a task-augmented request, has two ways to see a task cleaned up. The proposal is a historical record of the experimental tasks feature in the `2025-11-25` specification. The draft specification relocates tasks to the `io.modelcontextprotocol/tasks` extension (SEP-2663).

**Background.** A task stands for the execution state of a request. Its metadata consists of the unique `taskId`, the current `status`, a `pollFrequency` suggesting milliseconds between status checks, and `keepAlive`, the milliseconds for which results remain available after completion.

**Option A: rely on `keepAlive`.** The requestor asks for a retention period in the same `_meta` entry that turns the request into a task:

```json
{
  "modelcontextprotocol.io/task": {
    "taskId": "786512e2-9e0d-44bd-8f29-789f320fe840",
    "keepAlive": 60000
  }
}
```

The client generates `taskId`, a required string, while `keepAlive` is an optional number. It is only a request, and the receiver (the party executing the task) MAY override it.

**Option B: send `tasks/delete`.** This is the choice when a task contains sensitive data. Requestors SHOULD delete such tasks promptly instead of depending solely on `keepAlive` expiration.

**What deletion does not guarantee.** The outcome depends on the receiver:

- It MAY accept or reject any delete request at its own discretion.
- It MAY offer no deletion support at all.
- It MAY restrict deletion to certain statuses, for example terminal ones only.

When a receiver does accept, it SHOULD remove the task together with every associated result and piece of metadata. A requestor therefore has to be ready for a delete request to be refused.